A game studio's quest-text generator is moving from the Claude API to cloud platforms. Its retry code hands a refusal's partial text to another model to finish, sometimes from a different service account, and the team asks what will survive the move.

The code relies on fallback credit, in beta on each of these platforms, which lets a refused request be retried on another model without paying to cache it twice. On Microsoft Foundry the binding is familiar: the token belongs to the organization and workspace, as on the Claude API.

Amazon Bedrock and Claude Models on Google Cloud (Google managed) differ in three ways. They have no workspaces, and the token is bound to the caller identity. It redeems only with the unchanged request, so finishing partial text won't redeem it. It also redeems only on the platform that issued it.